An independent research analyst, Maurice Watanabe, covers an awkward mix of subjects for his clients. In one week he may be asked about a consumer brand, a listed company's shares and a digital coin. He asks a colleague whether a single add-on for Claude could cover the social chatter and market picture for all of them.

His colleague points him to LunarCrush, a plugin in the Claude marketplace. According to its listing, the plugin provides access to "comprehensive social analytics and market intelligence" for four kinds of subject: companies, brands, stocks and cryptocurrencies. Those four categories include each thing Maurice is asked about. The listing says that this access comes through LunarCrush's AI-data platform, so LunarCrush is the provider behind it. The word "comprehensive" is the listing's own description. Maurice can add the plugin with the listing's "Add to Claude" link.